Allowed hosts in a Claude Managed Agents (beta) cloud sandbox can become an exit for files when a prompt injection, meaning instructions planted in content the agent reads, takes effect. Such content includes repository files, fetched web pages, output from third-party tools and other untrusted input. Two measures reduce the risk. The first sets the permission policy of the `bash` tool to `always_ask` or `auto`. The second applies when the environment has no `packages`: leave `allow_package_managers` at `false` and put only the hosts the agent needs in `allowed_hosts`.